**Q: Which version of the Zoom Video SDK is the Zoom plugin's Android versioning guidance written against?**

It is written against version 2.5.0. The partner-built Zoom plugin for Claude, kept in the GitHub repository anthropics/knowledge-work-plugins, has an Android Video SDK reference titled "Android Versioning and Compatibility". Under its package evidence, that reference names the SDK package `zoom-video-sdk-android-2.5.0.zip` and gives the package's internal version as `v2.5.0 (37500)`. The file lives at `partner-built/zoom-plugin/skills/video-sdk/android/references/versioning-and-compatibility.md`. If your project uses a different release, keep in mind that the same reference tells readers to expect method additions and renames from one release to another.